# Decision Guide: Bundle, Claude Tag Settings, or Terraform?

Administrators who configure Claude in Slack through Claude Tag have several routes. A Bundle is a named package of access (connectors, repositories, plugins, credentials, domains) plus optional instructions for Claude. Attaching one to a Slack channel or workspace lets Claude use a team's tools there. The questions below help in choosing a route. The Claude Tag API is a beta for Claude Enterprise organizations only.

**Should Claude have the same access in several places?** Choose a Bundle. It suits identical access in several channels or across a whole workspace.

**Is access granted by automation?** Bundles fit the case where a pipeline gives teams their tools.

**Might the access need to be withdrawn?** Bundles are also the tool for taking back access that a channel or workspace was given.

**Do the instructions concern a set of tools?** Update the instructions on the Bundle that holds those tools.

**Do the instructions concern a single channel or workspace?** Change the Claude Tag settings instead of using a Bundle.

**Does the organization already use Terraform?** Claude Tag can be managed with Terraform.

After settling on a Bundle, one decision remains: where to attach it. The members of a channel can use that channel's Bundles through Claude, so a sensitive Bundle belongs only on private channels. A workspace is the wrong place for one, because a Bundle attached to a workspace also reaches its channels, public ones included. Reserve workspace attachments for access that suits members of public channels too.